**Stopping Claude from answering when Slack guests are around, workspace-wide**

*Q: We have lots of channels with guests. How can I make Claude stay silent whenever one is present, without a request per channel?*

A: Update the workspace with the Claude Tag API (beta, Claude Enterprise organizations only). You need its API ID, which starts with `slws_` and is returned by List Slack Workspaces. In Python:

```python
import anthropic

client = anthropic.Anthropic()

workspace = client.beta.organization.claude_tag.slack_workspaces.update(
    "slws_011CZkZnWa7xPc3uJfZe5LgT",
    settings={"guest_policy": {"type": "restrict"}},
)

print(workspace.settings.guest_policy)
```

With `restrict`, Claude doesn't answer while a guest is in a channel. The value reaches every channel that has no guest policy of its own, and the change can end Claude's running sessions in those channels.